Getting the original names, NHS numbers or postcodes back after they have been swapped for labelled tokens requires a way to reverse the substitution. A token map serves that role in one Claude marketplace plugin, making its pseudonymisation fully reversible so that the real identifiers can be restored. The plugin built this way is Redacta.